**Prompt caching and data handling**

Prompt caching speeds up Claude API requests by keeping a processed form of a prompt prefix for a limited period, called the time to live (TTL). A cache retains something by definition, so it is reasonable to ask how the feature fits with zero data retention (ZDR).

The feature is ZDR eligible, although restrictions apply to Covered Models. It is eligible for HIPAA readiness as well. The endpoint to which these data handling statements apply is `/v1/messages`.

Eligibility rests on what is and is not kept. Under ZDR, neither your prompts nor Claude's outputs are stored. What the cache holds are KV (key-value) cache representations and cryptographic hashes. These stay in memory for the length of the cache TTL, and they are promptly deleted once the entry expires.

The Messages API offers prompt caching widely. On the Claude API, Claude Platform on AWS, and Claude Models on Google Cloud (Anthropic managed), its status is available for all models; those three platforms also offer caching in Managed Agents, where the status is beta, again for all models. Amazon Bedrock, Amazon Bedrock (bedrock-runtime), Claude Models on Google Cloud (Google managed), and Microsoft Foundry provide prompt caching through the Messages API, likewise for all models.

When reading these facts together, keep availability and data handling separate. Availability tells you which platforms and APIs let you cache. The ZDR and HIPAA statuses describe how cached data is treated, and `/v1/messages` is the endpoint named for them.